**Our `ant` CLI job gets `credential-exposure` from the Claude Plugins API, but a teammate's raw HTTP call gets `credential_exposure` for the same plugin. Who's right?**

Both are, because the spelling depends on the beta header. As of December 14, 2026, when the Plugins API left beta, requests without the `ce-plugins-2026-09-01` header received `content_scan.reason` values with underscores, such as `credential_exposure`. SDK and `ant` CLI releases that send the header received hyphens, such as `credential-exposure`.

Your CLI release evidently sends the header, and your teammate's call leaves it out. Before you upgrade an SDK or the `ant` CLI, check any code that compares `content_scan.reason` values. An exact match on the hyphenated form won't match the underscore form.